Code that never names a region can rely on the `us-east-1` fallback in `AnthropicBedrock`, the Amazon Bedrock client. The same omission fails on Claude Platform on AWS, the Anthropic-operated service on AWS infrastructure, because its client assumes no region. A developer moving from Bedrock has to pass the region to the constructor or set the environment variable `AWS_REGION`, even when the intended region is `us-east-1`.